`anthropic.MessageBatchExpiredResult` marks a request in a Claude Message Batches API batch that expired, and the response to it is to resubmit. The Go SDK's `anthropic.MessageBatchErroredResult` needs a closer look: when `r.Error.Error.Type` is `"invalid_request_error"`, the request has to be corrected before it is sent again, and `r.Error.Error.Message` holds the error's message.

```go
switch r := result.Result.AsAny().(type) {
case anthropic.MessageBatchExpiredResult:
    fmt.Printf("[%s] expired - resubmit\n", result.CustomID)
case anthropic.MessageBatchErroredResult:
    fmt.Printf("[%s] %s: %s\n", result.CustomID, r.Error.Error.Type, r.Error.Error.Message)
}
```